`MONGO_URI` is an optional environment variable holding the MongoDB connection string in the MongoDB cookbook's self-hosted sandbox for Claude Managed Agents. It is exported on the host before running `./start.sh`:

```sh
export MONGO_URI="mongodb+srv://<user>:<password>@<cluster>/"
```

The value then flows from the poller to `on-work.sh` and on into each per-session container. There the agent can open a connection through `pymongo` by calling `MongoClient(os.environ["MONGO_URI"])`.